**Q: We have years of dashboards and old queries lying around. How does Atlan's Analytics Agent plugin for Claude actually turn that into something useful?**

Atlan's Claude marketplace listing splits the work between the plugin and you. The plugin goes first: it extracts the context held in your dashboards and past queries, adds detailed information to that context, and validates it. Your part follows. You choose where the context is kept, either locally or saved to Atlan Trident, and then you ask it questions and build a dashboard. The listing, written in the plugin's own voice, puts the first half as "I extract the context in your dashboards and past queries, add detailed information to it and validate it."